**Compacting on the client with nothing left to fail**

If a request replays no thinking blocks, the preserved-thinking check has nothing to reject. That check, applied by the Claude API on models like Claude Sonnet 5.5 and Claude Fable 5.2, compares each block's `signature` with the conversation sent before it. A client can use this when a conversation grows too long: send one user message holding a summary, add the new user turn, and omit everything older. Summarizing only the last N turns and discarding the rest works too, unless older content goes back verbatim. This recommended client-side shape is called simple compaction.